# Worked example: a personal key for a first Claude API prototype

Priya wants to try the Claude API from her laptop. Her role allows key creation, and her prototype runs in one workspace. She needs a Developer API key, the secret that her code will present when it calls Claude.

She signs in to the Claude Console at platform.claude.com and goes to `platform.claude.com/keys/api-keys`. After she clicks **Create key**, the dialog opens with other ways to connect, so she clicks **Somewhere else** to reach the key form.

The form asks for a name and three choices:

| Field | What it controls | Priya's choice |
|---|---|---|
| Name | The key's label | `priya-prototype` |
| **Expires** | The key's lifetime | A period that covers the prototype |
| **Linked account** | Who the key acts as | Her name, marked **(you)** |
| **Scope** | The workspace it works in | Her prototype's workspace |

Choosing her own name gives her a personal key. A service account in that field would have produced a service account key, and **Not linked** would have produced a legacy workspace key.

The Console then displays the whole key, and it does so only this once. Priya saves it in her secrets manager and sets it in her terminal:

```bash
export ANTHROPIC_API_KEY="sk-ant-..."
```

Programs that she launches from this shell session with the Claude SDK or the CLI now find the key in that variable automatically.